**A colleague insists that anything on Google Cloud gets a trimmed model list for Enterprise Frontier Safeguards. We're on the Anthropic managed offering and mix Claude Sonnet 5.5 with Claude Haiku 4.5. Are we stuck?**

Both of your models are supported. On Claude Models on Google Cloud (Anthropic managed), Enterprise Frontier Safeguards (EFS) for customer traffic covers the same models as the Claude API, in beta on the Messages API: Claude Fable 5.2, 5.1 and 5; Claude Opus 5.6, 5.5, 5, 4.8, 4.7, 4.6 and 4.5; Claude Sonnet 5.6, 5.5, 5 and 4.6; and Claude Haiku 5.5 and 4.5.

EFS gives eligible customers supported models with their safety data in a bucket that you or they hold. The shorter, Fable-only list belongs to the Google managed offering.